Tenants of a property-management firm file repair requests through a web form, and a developer is adding a background job that asks Claude to sort them by urgency. The firm runs its logins through Okta. The developer wants the job to prove who it is through Okta too, but is unsure what kind of Okta identity the Claude API would take from a program with no person behind it.

Claude Platform supports this through Workload Identity Federation (WIF), which authenticates workloads to the Claude API with short-lived identity tokens from an organization's own identity provider. Okta works as such a provider. The identities it federates to the Claude API are Okta service application identities, so the triage job should have an Okta service application as its identity.

On the Anthropic side, WIF is organized around service accounts, federation issuers, and federation rules.